A team lead finds a ticket's status changed overnight and wants to see its history, and also wants a copy of the project before reorganizing it. The Canopy build plan, `prompts/canopy/BUILD_PLAN.md` in Anthropic's archived riv2025-long-horizon-coding-agent-demo repository, specifies features for both.

Activity logging tracks all changes to issues, with types such as created, updated, commented and status changed. Entries appear in the issue detail activity tab and in an activity feed on the dashboard. The plan keeps this local only, with no external logging.

For data portability and backup, Canopy is specified to export a single project or all data to JSON, import a project from JSON, and import from CSV in a basic format. A clear-all-data option also exists. The lead would check the activity tab for the status change, then export the project to JSON before moving things around.